Paid image and video generation spends a user's credits, so Claude is told to pause at two points when it drives QuickDesign. The first pause comes before anything is generated and takes the form of a plan summary. The second comes after an image edit made with Nano Banana (a "banana edit") and holds until the user approves it for Seedance reference-to-video (R2V). These are Gate 1 and Gate 2 of the QuickDesign skill, defined as mandatory in `confirmation-rules.md` in anthropics/claude-plugins-community, which warns that skipping one costs the user both credit and trust.